**Both proxy keys ended up in our Claude Desktop on 3P config. Which one applies?**

`egressProxyPacUrl` does. Claude Desktop on 3P has two managed configuration keys for pinning a proxy: `egressProxyUrl`, which holds a fixed proxy address, and `egressProxyPacUrl`, which holds the address of a PAC (proxy auto-configuration) script. When both are set, the PAC key wins.

With `egressProxyUrl` set to `http://proxy.example.com:8080` and `egressProxyPacUrl` set to `http://wpad.example.com/proxy.pac`, the script decides the routing. To have the fixed address apply, set only `egressProxyUrl`. The app reads both keys once at launch, so quit and reopen it after the change. Both keys need Claude Desktop 1.44121.1 or later; earlier releases ignore them and follow the OS proxy settings.